# How to generate Claude Code's telemetry headers with a script

Claude Code exports telemetry through OpenTelemetry, and an enterprise collector may require credentials that change over time. A headers helper is a script that Claude Code runs to produce the HTTP headers for those exports.

**1. Check the protocol.** Dynamic headers apply only to `http/protobuf` and `http/json`. Under `grpc`, Claude Code uses nothing but the static variables: `OTEL_EXPORTER_OTLP_HEADERS` and its per-signal variants.

```bash
export OTEL_EXPORTER_OTLP_PROTOCOL=http/protobuf
```

**2. Write the script.** Its output must be valid JSON in which each key and value is a string, representing an HTTP header. This one calls two scripts of your own to fetch credentials:

```bash
#!/bin/bash
echo "{\"Authorization\": \"Bearer $(get-token.sh)\", \"X-API-Key\": \"$(get-api-key.sh)\"}"
```

**3. Register it.** In `.claude/settings.json`, set `otelHeadersHelper` to the absolute path of an executable file, or to a shell command line with arguments. A Windows path that contains spaces has to be quoted inside the JSON value.

```json
{
  "otelHeadersHelper": "/path/to/generate-otel-headers.sh"
}
```

**4. Decide on the refresh interval.** To refresh tokens, Claude Code runs the helper again every 29 minutes by default. The `CLAUDE_CODE_OTEL_HEADERS_HELPER_DEBOUNCE_MS` environment variable sets a different interval.

**5. Test the output.** Run the script by hand and confirm that it prints the JSON object. When the helper fails or prints something that breaks the format, your backend gets nothing from the session until the helper works again. The `otelHeadersHelper failed` warning is where to begin finding and fixing the cause.